A security director at a very large retailer has plenty of tools that tell her what is broken. Her dashboards are full of findings, yet nothing in her stack helps her close them, and she wants to know whether any vendor works on the fixing side.

Cogent is one such company. It is an applied AI lab and a cybersecurity startup in North America that builds agents to automate critical security tasks for Fortune 1000 enterprises, and it does so on the Claude Platform. The Cogent case study on claude.com draws the contrast directly: many security tools concentrate on finding vulnerabilities, while Cogent concentrates on fixing them. Its automation covers three stages of the vulnerability lifecycle, namely investigation, prioritization and remediation, so the work after discovery is handled as well.